To judge whether a recent change helped, the maintainer of a wine-pairing assistant has been timing requests with a stopwatch script. The numbers jump around and settle nothing about whether the long cellar list is being reused.

The Claude Messages API reports prompt caching activity directly in each response's usage. Two fields track how well a caching strategy works: `cache_creation_input_tokens`, the new tokens written to the cache, and `cache_read_input_tokens`, the tokens retrieved from it. Print them with the Python SDK:

```python
response = client.messages.create(
    model="claude-opus-5-6",
    max_tokens=1024,
    system=[
        {
            "type": "text",
            "text": cellar_list,
            "cache_control": {"type": "ephemeral"},
        }
    ],
    messages=[{"role": "user", "content": "What goes with grilled trout?"}],
)
print(response.usage.model_dump_json())
```

A first request shows tokens created and 0 read. A repeat that hits the cache shows the cellar list under `cache_read_input_tokens`.